**Porting guide: listing session files without an Anthropic SDK**

A team that moves its Claude Managed Agents (beta) file collection from TypeScript to a plain HTTP client or a shell script has four details to carry across. The starting point is this SDK call, which lists the Files API entries that belong to one session:

```ts
client.beta.files.list({
  scope_id: session.id,
  betas: ["managed-agents-2026-04-01"],
});
```

**The filter.** On raw HTTP, `scope_id` becomes the query parameter `?scope_id=<session_id>` on the file listing request.

**The header.** The `betas` array in the SDK call is there because `scope_id` filtering requires the `managed-agents-2026-04-01` beta header and `client.beta.files` does not add it. The HTTP version sends the header directly:

```
anthropic-beta: managed-agents-2026-04-01
```

A shell script can use the `ant` CLI, where both pieces are flags:

```
ant beta:files list --scope-id <session_id> --beta managed-agents-2026-04-01
```

**The ID.** Whatever `sessions.create()` returned, such as `sesn_011CZx...`, goes into the request character for character. The API validates the prefix, so a script that stores only the part after `sesn_` must be changed to keep the whole string.

**The timing.** Output files can take roughly 1-3 seconds after `session.status_idle` to be indexed. The ported code should repeat an empty listing once or twice before it concludes that the agent wrote nothing.

Any code that stays on an SDK has a version floor: `scope_id` is typed from `@anthropic-ai/sdk` 0.88.0 and from Python `anthropic` 0.92.0 onward, and older releases do not type it.